Getting go-to-market leaders aligned on scenarios and rubrics took 1 to 2 months, longer than the roughly 3 weeks needed to stand up the agent that uses them. SVP of Operations Britt DeJohn regarded the build with Claude as the easy part of the project. Both timelines come from Anthropic's case study on Impel, a maker of vertical AI solutions for automotive dealers and OEMs, and describe its flagship dealer roleplay agent.